# Troubleshooting: the Managed Agents session starts, but Notion MCP authentication fails

**Symptom.** A Claude Managed Agents session whose agent declares the hosted Notion MCP (Model Context Protocol) server at `mcp.notion.com` is created without complaint. The event stream then carries a `session.error` event describing an MCP auth failure.

**Why creation succeeded.** An invalid vault credential does not block session creation. A vault is the store of credentials that Anthropic manages for you, and when one of its credentials is invalid for a declared MCP server, the session is still created. The failure is reported through `session.error`, so a successful create call does not prove that the credential works.

**Check 1: the kind of token.** If the stored value begins with `ntn_`, it is a Notion integration token. That token authenticates against Notion's REST API, and it will not work as a vault credential for the Notion MCP server. Hosted MCP servers such as `mcp.notion.com` and `mcp.linear.app` typically require OAuth bearer tokens instead of the service's native API keys, because MCP auth and REST API auth are separate systems.

**Check 2: the URL.** The credential's `mcp_server_url` has to match the URL of the declared server. A different path, a different subdomain or a non-default port breaks the match. When no credential matches, the connection is attempted unauthenticated.

**When authentication is tried again.** After a failure caused by an invalid credential, the retry happens on the session's next transition from `session.status_idle` to `session.status_running`. Watch the events after that transition to see whether another `session.error` reports an MCP auth failure.